**Why an alert script stays silent and exits with 0**

Printing nothing and exiting with code 0 is the correct behavior for a script that alerts the user of a Claude Desktop SSH remote session, where the Claude Code engine runs on the host. A script that writes output or returns another code risks extending Claude's turn when it was meant only to report on it. The cause is the `Stop` hook, whose output and exit code are able to keep a turn going.